**Can a shared link reach a host that the organization hasn't approved?**

An administrator who has limited Claude Desktop's SSH sessions to approved hosts may wonder whether a link offers a way around that limit, given that anyone can write a `claude://code/new` link with any `ssh_host` value. It doesn't, because the check on approved hosts happens at the moment Desktop connects. The setting being checked is the `sshHostAllowlist` key in Claude Code's managed settings, and it applies to SSH links, which need Desktop v2.110.0 or later.